**Getting 1M tokens of context from the 4.6 models**

Sonnet 4.6 and Opus 4.6 do not start with the 1M token context window in Claude Code on Google Cloud's Agent Platform (formerly Vertex AI); you have to select it. One route is the login setup wizard: choose its 1M context option as it pins either model. The other route, for a version pinned by hand through an `ANTHROPIC_DEFAULT_*_MODEL` variable, is to end the model ID with `[1m]`:

```bash
export ANTHROPIC_DEFAULT_SONNET_MODEL='claude-sonnet-4-6[1m]'
```